**Q: I'm trimming our Linked billing schema. Billing works without ever reading the customer token columns, so why keep them?**

It works because Claude API requests sent as your operator service account name the customer through the `anthropic-user-profile-id` header and don't need the customer's OAuth tokens. Keep the columns anyway. In this Claude Platform OAuth beta, the code exchange returns the tokens only once, and you need them to use a separate credential for each customer.

Dropping a refresh token is the costly mistake: if you asked for one with `offline_access` and discard it, getting another means unlinking the customer and having them link again. Store `access_token` and `refresh_token` as secrets.